**When a client tool and the advisor are both waiting**

Suppose an executor model on the Claude API calls your custom `run_bash` tool and, in that same turn, requests guidance through the beta advisor tool without receiving a result. Your application acts first by supplying `tool_result` blocks for the client tool. The advisor model, the stronger model being consulted, runs as your next request begins. Because a client result is owed, the response ends with `stop_reason: "tool_use"`; a lone dangling advisor call would have produced `"pause_turn"`.